**Why can I only read, not send, after connecting to an old session?**

*I ran `ant beta:sessions connect` on last week's Managed Agents session. The transcript is there but I can't step in.*

Check the state of that session. The `ant` CLI's `ant beta:sessions connect` command, which attaches a terminal to an existing session, is read-only in two cases: when the session is `terminated`, and when it has been archived. In either case you can view the session but not act on it.

The interactive features, namely sending a message, interrupting the agent, and allowing or denying a waiting tool call, are not available in that read-only view.